**Q: I've always just rebuilt the tools array each turn and dropped whatever the agent no longer needs. Fine on Claude Sonnet 5.6?**

Not if you send thinking blocks back. In that case, Claude Sonnet 5.6 needs earlier turns, the system prompt, and tools kept unchanged. To take a tool away mid-conversation, use `tool_removal` blocks.

Two related steps apply to multi-turn Messages API code. When a conversation changes models, send the full history. And if your agent clears tool results, test that behavior on Claude Sonnet 5.6 before switching production traffic. All of these are on the migration checklist regardless of the model you're leaving.